Aisha runs the help desk for an engineering department and sorts Claude Code tickets each morning. Several mention tokens or the number 401, and she is unsure whether to file them as service outages or as sign-in trouble.

Claude Code treats all of these messages as authentication errors:

- `OAuth token revoked`
- `API Error: 401 OAuth` followed by `token has expired`
- `Failed to authenticate: OAuth token revoked`
- `API Error: 401 Invalid authentication credentials`
- `Failed to authenticate: OAuth session expired and could not be refreshed`

They belong to a different category from server errors such as `API Error: 500 Internal server error`. Aisha can file them under sign-in and credentials. The same messages apply in the Claude Code CLI, the Desktop app and cloud sessions, since all three wrap the same CLI.